**Continuing earlier work in Slack**

To carry on with a task that `@Claude` began in Slack, a person replies in the thread where the task was first given. That thread is the session's home from the opening tag onward, and the session doesn't move elsewhere. Claude Code users might look for `--continue` or `/resume`, but in Claude Tag the thread reply does that job.